**Sandbox isolation, file access and workspace scoping**

Sandbox isolation in the Claude API code execution tool is full: a container is separated from the host system and from every other container. File access inside it is limited to the workspace directory only. Workspace scoping is a third rule, under which a container is scoped to the workspace of the request, in the same way as the Files API.